With Resumable Messages turned on, a refused Claude request falls outside the basic try-each-model retry. That basic loop sends one request to a list of models until a response has a `stop_reason` other than `"refusal"`. A refused request that enables Resumable Messages takes a different path: the procedure for refusals and fallback with Resumable Messages, which is used in place of the simple loop.